**Q: I ran `claude --worktree` on our big repo and got an error containing "This repository is a partial clone". What does it want from me?**

Claude Code couldn't fetch every git object that the new worktree's starting commit needs, so it couldn't create the worktree, the separate working directory with its own branch that the session would have run in.

The error message contains the remedy. Find the sentence that ends in `try again` and take the step it describes. Then retry from the same shell where you took that step. You can run the flag again:

```bash
claude --worktree
```

If you had asked Claude for a worktree during a session, start `claude` in that shell and ask again.